openpyxl's `Workbook` class is the starting point for new Excel files in the xlsx skill of the excel-demo in anthropics/claude-agent-sdk-demos. `wb.active` gives the sheet to write to. A cell accepts either a plain value or a formula written as a string, `sheet.append` adds a row of data, and `wb.save` writes the file:

```python
from openpyxl import Workbook

wb = Workbook()
sheet = wb.active

sheet['A1'] = 'Hello'
sheet['B1'] = 'World'
sheet.append(['Row', 'of', 'data'])
sheet['B2'] = '=SUM(A1:A10)'

wb.save('output.xlsx')
```